Six product groups produce local sessions in the Compliance API, provided the user is signed in with a Claude Enterprise account and the session runs on the user's machine: Cowork in Claude Desktop; Claude Code in the terminal, Claude Desktop, or an IDE extension; the Claude Science desktop app; Claude for Microsoft 365 in Excel, PowerPoint, Word, and Outlook; the Claude add-ins for Google Docs, Google Sheets, and Google Slides; and the Claude in Chrome extension for its classic side panel and scheduled shortcuts. Coverage is stable for Cowork, Claude Code, and Claude for Microsoft 365, and in beta for the others.